**Linking supporting files from `SKILL.md`**

`SKILL.md`, the instruction file of a Claude Code skill, should reference the supporting files stored in the same skill directory. Each link comes with a few words of description, which tell Claude what the file contains and when to load it. One way to do this is a short list under an `## Additional resources` heading:

```markdown
## Additional resources

- For complete API details, see [reference.md](reference.md)
- For usage examples, see [examples.md](examples.md)
```